For an asset register, database administrator Lena needs a table with one row per Claude organization. She has been matching rows on the names people give her, and she wants to know which columns to create and which one can serve as the key.

Each organization object returned by the Compliance API's `GET /v1/compliance/organizations` endpoint has these fields:

- `created_at` is the creation time, a string in RFC 3339 format.
- `name` is the organization name.
- `uuid` is the organization's unique identifier, in UUID format.
- `organization_type` is optional and gives the kind of organization.

```json
{
  "created_at": "2025-03-12T18:22:41.123456+00:00",
  "name": "Acme Corp",
  "uuid": "a1b2c3d4-e5f6-4789-a012-3456789abcde",
  "organization_type": "claude_enterprise"
}
```

Lena can key her table on `uuid`, since it is the unique identifier. The column for `organization_type` must accept empty values, because that field is optional and can be null.